An operations lead for a fitness coaching app picked the company's Google Cloud Storage bucket for a workspace in the Claude Console and clicked **Save**. Launch is this afternoon, and he wants proof that the save worked.

Saving a workspace with Enterprise Frontier Safeguards (EFS, beta) and a customer-owned bucket turns Anthropic Human Review off, which can take up to 2 hours. The sign of success is on the **Workspaces** page (`https://platform.claude.com/settings/workspaces`): in the workspace's side panel, **Case review by** reads **My organization**.

If it reads anything else, he opens the workspace on the **Data retention** page and clicks **Save** again, even with nothing changed. If he can't, or **Case review by** still doesn't read **My organization**, he contacts the Anthropic account team before sending real traffic.